**What does it take to build an AI tutor, according to Super Teacher's founder?**

Tim Novikoff, who founded the elementary school tutoring platform Super Teacher, splits the job in two. In Anthropic's case study on the company he said, "Creating an AI tutor requires two key components: building a platform for automated instruction at scale, and developing educational content for that platform." The first component is the software that delivers instruction to many students, and the second is the material it teaches. Super Teacher's use of Claude follows the same division, with Claude generating initial code on the software side and first drafts of lessons on the content side.